**Q: I clicked a link from our runbook, Claude Code opened, and there's a line under the input box saying `Prompt from an external link`. Did something go wrong?**

Nothing went wrong. You opened the session through a deep link, a `claude-cli://` URL that starts Claude Code in a new terminal window and can fill in a prompt for you. When a session opens that way, Claude Code shows a warning line below the input box that reads `Prompt from an external link`.

The line stays visible until you either send the prompt or clear it. The pre-filled text hasn't been sent yet, so read it while the warning is showing, edit anything you want to change, and press Enter when you're ready to send.